**Environment secret**

The environment secret is the single shared credential of a Claude Code self-hosted environment. Runners, the processes you deploy to execute cloud sessions, use it to authenticate and to register with the environment. It is displayed one time only, when the environment is created. In the claude.ai admin UI its label reads **environment key**, so the two names refer to one credential. Self-hosted environments are in public beta on Team and Enterprise plans.